# Flashcards: name the Claude offering or feature from its clue

Cover the answers and work through the clues. Most concern the cloud offerings, which exist so that a team can use Claude with the account and billing it already has.

**Clue:** How many cloud offerings carry Claude, and what are they called?
**Answer:** There are four: Microsoft Foundry, Claude Models on Google Cloud, Claude Platform on AWS and Amazon Bedrock.

**Clue:** Its endpoints are Azure-native.
**Answer:** This is Microsoft Foundry, which bills through the Azure Marketplace.

**Clue:** AWS runs it within the AWS security boundary.
**Answer:** The offering is Amazon Bedrock.

**Clue:** The bill comes through AWS Marketplace, yet AWS is not the operator.
**Answer:** Claude Platform on AWS matches, and Anthropic operates it.

**Clue:** Either of two companies may be the operator.
**Answer:** Claude Models on Google Cloud is operated by Anthropic or by Google.

**Clue:** Where are Claude Models on Google Cloud billed?
**Answer:** They are billed through Google Cloud.

**Clue:** A developer sends Claude a chart as an image and asks what it shows. Which Claude Platform feature is at work?
**Answer:** Vision is the feature that lets Claude read and analyze images sent to it.

**Clue:** List seven more Claude Platform features.
**Answer:** Thinking, web search, file handling, prompt caching, fast mode, computer use and streaming are all platform features.